**Worked example: a keyless Foundry connection for the Claude Office add-in**

An administrator connects the Claude Office add-in directly to a Foundry resource. The usual method is to supply the resource's static `azure_api_key`, but this administrator wants each user to authenticate with their own Entra identity. Using the `build-manifest.mjs` script from the `claude-for-msft-365-install` plugin, they leave the key out and run:

```bash
node "${CLAUDE_PLUGIN_ROOT}/scripts/build-manifest.mjs" office manifest.xml \
  azure_resource_name=<your-foundry-resource> \
  entra_sso=1 \
  graph_client_id=<your-app-guid> \
  entra_scope=https://cognitiveservices.azure.com/.default \
  gateway_auth_source=entra
```

Had `azure_api_key` stayed in the command next to `gateway_auth_source=entra`, the key would have been ignored.

Two conditions must hold on the Microsoft side. First, the Entra app named by `graph_client_id` needs the Azure Cognitive Services `user_impersonation` delegated permission. A self-exposed API is not what this setup uses, because the scope points at Azure's Cognitive Services resource. Second, each user must hold the **Cognitive Services User** role on the Foundry resource.

The administrator's organization had already registered an Entra app for Claude Desktop's Foundry sign-in. Desktop uses the same scope, so that app works unchanged. The scope fits because the add-in signs in each user through Nested App Authentication, a per-user delegated flow that pairs with `user_impersonation`, whose audience is `https://cognitiveservices.azure.com`.

When a user chats, the add-in obtains an access token audienced to `cognitiveservices.azure.com` and presents it as `Authorization: Bearer` on every Foundry call, re-acquiring it before it expires. Azure validates the token and then checks the user's role. No key is stored anywhere.